**Q: I do everything on claude.ai in a browser tab. I figured connectors work the same everywhere, so I can use the Blender one there too, right?**

Not this one. The Blender connector does not work on claude.ai in the browser. It needs Blender running on the same machine as Claude, which is why it requires Claude Desktop. To use it, add the Blender connector in Claude Desktop on the computer where you run Blender, install the companion add-on inside Blender, and start the connection from Blender each time you work. The connector is built on the open Model Context Protocol (MCP), so it also works with other MCP clients, including Claude Code.